A team runs a data-migration agent that works for a long stretch, moving customer records between two databases through dozens of tool calls. Users used to stare at a silent screen, so the developers put a rule in the system prompt:

```text
After every 3 tool calls, summarize progress
```

They have now moved the agent to Claude Opus 4.8 on the Claude API and wonder whether the rule still earns its place. The thing to try is deleting it. Over a long agentic trace (the extended run of steps and tool calls an agent makes on one task), Claude Opus 4.8 gives the user more regular, higher-quality updates by itself. Scaffolding that forces interim status messages is therefore a candidate for removal. The team can run a migration with the line taken out and read the updates the model writes unprompted.